**How do a Claude agent's progress notes and its test tracker refer to each other?**

Through test numbers. In Anthropic's example, `tests.json` holds a `tests` array whose entries have an `id`, `name`, and `status`, plus the top-level counts `total`, `passing`, `failing`, and `not_started`:

```json
{
  "tests": [
    { "id": 1, "name": "authentication_flow", "status": "passing" },
    { "id": 2, "name": "user_management", "status": "failing" },
    { "id": 3, "name": "api_endpoints", "status": "not_started" }
  ],
  "total": 200,
  "passing": 150,
  "failing": 25,
  "not_started": 25
}
```

The companion `progress.txt` lists the fixes completed in the session, names the failing test by number as the next step, and repeats the warning against removing tests:

```text
Session 3 progress:
- Fixed authentication token validation
- Updated user model to handle edge cases
- Next: investigate user_management test failures (test #2)
- Note: Do not remove tests as this could lead to missing functionality
```